**Code review: a test-fixing script that relies on project settings**

The change adds this to the repository's `.claude/settings.json`:

```json
{
  "permissions": {
    "defaultMode": "auto"
  }
}
```

It also adds a script that runs Claude Code non-interactively:

```bash
claude -p "Run the test suite and fix any failures"
```

**Comment on the settings file.** This value won't take effect. `permissions.defaultMode` in a project's `.claude/settings.json` chooses the permission mode that terminal sessions in that project start in, but two values are not honored there: `auto` and `bypassPermissions`. Teammates who use the VS Code extension wouldn't be affected by any value in this file, because the extension doesn't consult project settings for its starting mode.

**Comment on the script.** Unless another settings file supplies a mode, this run has none set. On Claude Code v2.1.302 or later, that means Manual mode, whose config value is `default`. The edits and commands that need approval will be denied, since the change adds no allow rule, hook, `canUseTool` callback or `--permission-prompt-tool` to approve them.

**Suggested change.** Remove the setting and request auto mode on the command itself. In auto mode a classifier model reviews the calls, so you don't have to enumerate them first.

```bash
claude -p "Run the test suite and fix any failures" --permission-mode auto
```

If the script later moves to the Agent SDK, set the permission mode option. In TypeScript:

```typescript
const options = {
  permissionMode: "auto"
};
```

In Python, import `ClaudeAgentOptions` from `claude_agent_sdk` and write `options = ClaudeAgentOptions(permission_mode="auto")`.

**Before merging.** Confirm that the script uses a model that supports auto mode and that the organization hasn't turned it off, because either condition sends the session back to Manual.